**Can `list_amount` show me what our Priority Tier traffic would have cost without the commitment?**

No. On the cost endpoint of the beta Usage and Cost Analytics API (`GET /v1/organizations/analytics/cost`), requests served under a Priority Tier commitment add zero token cost to `list_amount` (cost at list prices) as well as to `amount` (discounted cost). The commitment covers those tokens, and its fee is billed separately and is absent from this data.

Two related charges follow standard pricing. Web search on committed requests is billed at the standard rate. Requests that go past your committed capacity are served at the standard tier and priced there too. To see the committed volume in tokens, query `GET /v1/organizations/analytics/usage`, where those requests carry `service_tier: "priority"`.